Counts of errored and truncated attempts are reported next to the mean scores on a hillclimb results page beyond `report.html`, and those attempts never enter the means. A hillclimb is a series of changes to a Claude app, each scored against an eval. A variant (one version of the app) with two errored attempts and one truncated attempt shows a mean computed without those three, with the counts printed beside it.